**Strange one: our agent loop logged no error, the tool never fired, and the next few turns went off too. Model is Claude Opus 5, thinking disabled. Ideas?**

Read the visible text of the first bad turn. With thinking disabled, Claude Opus 5 occasionally writes a tool call into its user-facing reply and emits no structured `tool_use` block. The turn completes normally, which explains the clean logs, but the call is never executed.

The later turns suffer because that stray text stays in the conversation history that your loop carries forward. Tool-heavy workloads such as search hit this most often. The primary mitigation is to turn thinking back on and manage token cost with a lower effort level.